`/tmp/tear-sheet/calculations.csv` is the file where the S&P Global tear-sheet skill (partner-built plugin, anthropics/financial-services repository) has Claude write its derived-metric results in Step 3b. Its columns are `metric,value,formula,components`, so each row records a metric's name, its result, the formula applied and the input numbers. The skill shows these example rows:

```
metric,value,formula,components
gross_margin_fy2024,72.4%,gross_profit/revenue,"9524/13159"
revenue_growth_fy2024,12.3%,(current-prior)/prior,"13159/11716"
net_debt_fy2024,2150,total_debt-cash,"4200-2050"
```